**Counting human prompts per remote session: is `role == "user"` minus anything with `delivery` accurate?**

This is for a usage report built on Compliance API transcripts (Claude Enterprise).

**Answer:** That count can come out too high. The `delivery` object, which says how a message from another bot or Claude session arrived in Claude Tag, marks only some of the non-human messages. A `user` message without it can still have a non-human origin. Posts that an app makes through a person's Slack account can appear as `user` messages, and so can Claude's answers from that person's own session. Label the metric as "`user`-role messages" instead of "human prompts", because the missing `delivery` object does not establish that a person wrote the text.